**Q: Strange pattern here: brand-new sessions start fine, but when someone messages an old session after its runner exited, it hangs on Queued, shows Failed, or our hook times out. Why only those?**

One cause is a `spawn-runner` hook (the script that submits each on-demand runner's workload) that names or deduplicates workloads by session ID. This concerns Claude Code self-hosted environments, in public beta on Team and Enterprise plans.

```bash
name="runner-${CLAUDE_RUNNER_SESSION_ID}"
```

A session messaged after its runner exited is called re-opened. Its new spawn request carries a new order ID but the same session ID, so the hook builds an identical name. If nothing removed the first workload, the hook creates no new one and no runner starts. Every later request for that session ends the same way.